Verification of a customer-held Enterprise Frontier Safeguards (EFS) bucket on Claude Platform is a two-party job, done ahead of real traffic. The company sends test requests through the linked workspace, with the customer's user profile ID on them. The customer then looks for new objects in their Amazon S3 bucket or, on Google Cloud Storage, in their own folders of the bucket. Objects can take a while to appear, so the check may need some patience.